**`limits.max_model_request_bytes` at its default of `67108864`**

`limits.max_model_request_bytes` (variable `CMA_LIMITS__MAX_MODEL_REQUEST_BYTES`) fixes the most bytes of messages that one model call from a self-hosted Claude Managed Agents server can hold. The default, `67108864`, equals 64 MiB. Messages over the limit don't end the session at once: the server drops images and PDFs and then summarizes. The session ends if they still don't fit. Raise the value only when a model gateway accepts larger calls.